**As an admin, can I restrict which backends Claude Code talks to on our machines?**

Claude Code 2.1.285 introduced a managed setting for this, called `allowedProviders`. It limits which API providers a machine may use. The providers it covers are the Anthropic API, a custom endpoint, Bedrock, Mantle, Vertex AI, Foundry, Claude Platform on AWS, and a Cloud gateway. The limit is described per machine, so an organization that has standardized on Vertex AI, for example, can use `allowedProviders` to hold a machine to that provider.